Scientific documentation, literature synthesis and protocol analysis are among the use cases that Anthropic's life sciences playbook identifies as working best for AI pilot programs. The same material covers fixing success metrics ahead of going live, along with designing pilots so that they build momentum across functions. It appears under the heading "Launch a pilot" in The Enterprise AI Transformation Guide for Life Sciences.